Anthropic's guide "How Anthropic runs large-scale code migrations with Claude Code" (July 16, 2026) opens its list of best practices with a warning about itself: "Don't follow this guide blindly." The reason given is that each migration is different. Readers are advised to treat the six-step process as a starting point and to plan their specific migration with Claude before committing to it.